To show colleagues how editing a conversation discards Claude's reasoning, an engineer on a trivia game team writes a demo with the Python SDK. It exercises preserved thinking's prefix check, which fails a thinking block when earlier content changes.

```python
import anthropic

client = anthropic.Anthropic()
user_turns = [
    "How many positive integers below 500 have exactly 6 positive divisors?",
    "How many have exactly 8?",
    "How many have exactly 10?",
]
messages = []
for turn, user_turn in enumerate(user_turns, start=1):
    messages.append({"role": "user", "content": user_turn})
    response = client.beta.messages.create(
        model="claude-opus-5-6",
        max_tokens=16000,
        thinking={
            "type": "adaptive",
            "block_binding": {"prefix_mismatch_behavior": "drop_block"},
        },
        system="Answer briefly." if turn == len(user_turns) else anthropic.omit,
        messages=messages,
        betas=["thinking-binding-controls-2026-08-01"],
    )
    messages.append({"role": "assistant", "content": response.content})
    entries = response.input_transformations or []
    for entry in entries:
        if entry.type == "thinking_dropped":
            print(entry.type, entry.path, entry.reason)
```

The call uses the beta Messages method and passes the beta on each turn. `anthropic.omit` leaves `system` out until the last request, which changes the prefix on purpose. Appending `response.content` whole keeps thinking blocks in the history. The final loop prints the type, path, and reason of each dropped block.